**Multilingual support on Claude Platform**

Multilingual support refers to Claude's ability to carry out tasks in many languages besides English. Its release status on Claude Platform is stable. Anthropic describes the cross-lingual performance as strong relative to English, meaning that results in other languages hold up well against results in English. Claude is particularly strong on zero-shot tasks across languages, which are tasks given without worked examples in the prompt. Performance still varies from one language to another.